Rejecting a message in the end does not protect the code that ran first. When a program parses, decompresses, or verifies a message body and only afterwards consults its state guard, all the code that the parser touches can be reached in a state where the message is not permitted. The early reachability audit, stage 2 of the attack-surface-analysis skill in the Claude Security plugin for Claude Code, calls this gap "parse before state check" and treats it as a finding.